A student asks the maker of a flashcard app to disconnect his Claude account, and the app has no code for that yet. With Sign in with Claude (beta), an admin can do it by hand in the Claude Console using the ID of the sign-in connection, the lasting link between the app and the student's account. With the Admin role, she opens the app from the OAuth apps page, then:

1. On the **User events** tab, she finds the student's `sub` from his ID token claims and copies his most recent **Connection ID**.
2. On the **Overview** tab, she finds the row with that ID.
3. She selects **Unlink** from the row's menu and confirms.

User events covers sign-ins from the last 28 days. If the ID can't be found, the student can unlink on claude.ai instead.